The `/kb-article` skill in Anthropic's customer-support plugin teaches title writing through four good-versus-bad pairs. "How to configure SSO with Okta" beats "SSO Setup" by being specific and naming the tool customers search for. "Fix: Dashboard shows blank page" beats "Dashboard Issue" by stating the symptom. "API rate limits and quotas" beats "API Information" by using specific search terms. "Error: 'Connection refused' when importing data" beats "Import Problems" by including the exact error message.